Restricting even `kms:DescribeKey` to named workspaces takes more than a compartment ID list in a customer-managed encryption key (CMEK) policy on Claude Platform on AWS. Swap the wildcard `aws:SourceArn` value in both service principal statements for a JSON array, after which `StringEquals` may stay or go. Each array element is built from the `wrkspc_` workspace ID rather than the compartment ID, and takes the shape `arn:aws:aws-external-anthropic:<REGION>:<AWS_ACCOUNT_ID>:workspace/<WORKSPACE_ID>`, known as a full workspace ARN.